**Features explored by the Chief of Staff Agent recipe**

The Chief of Staff Agent, recipe 01 in the Claude Agent SDK part of Anthropic's claude-cookbooks repository, explores seven features:

- memory and context: persistent instructions with CLAUDE.md files
- output styles: communication tailored to different audiences
- plan mode: strategic planning without execution, for complex tasks
- custom slash commands: shortcuts for common operations
- hooks: automated compliance tracking and audit trails
- subagent orchestration: coordinating specialized agents for domain expertise
- the Bash tool: running Python scripts for procedural knowledge and complex computations